`web_fetch` and `web_search` are the two web tools in the Claude Managed Agents agent toolset, and each has an `enabled` setting (written `Enabled` in the Anthropic Go SDK). Set it to true only when the agent's job, as described, needs the web. If the job is general-purpose or open-ended, both tools stay off.